# Decision guide: picking an enum shape for MCP elicitation

When a Model Context Protocol (MCP) elicitation asks the user to choose from a fixed list of values, two questions decide the schema. Both distinctions were introduced by SEP-1330, an MCP proposal created on 2025-08-11. It records the design as accepted, so confirm the shapes against the current MCP specification.

**How many values may the user pick?**

- Exactly one: use a single-select enum. In a UI this corresponds to radio buttons.
- More than one: use a multi-select enum. In a UI this corresponds to checkboxes. Asking for several entries is a common pattern.

**Are the raw values fit to show?**

- Yes, they are human readable: use an untitled enum, with no separate title per value.
- No, they are not optimal for display: use a titled enum, which gives each value a title.

For a single choice among readable values such as "Red" and "Blue", the simpler option is the untitled form, which relies on the ordinary JSON Schema keyword `enum`:

```typescript
export type UntitledSingleSelectEnumSchema = {
  type: "string";
  title?: string;
  description?: string;
  enum: string[];
};
```

For a single choice among codes such as "#FF0000", the titled form pairs each value with a label. Here `const` holds the enum value and `title` holds its display name:

```typescript
export type TitledSingleSelectEnumSchema = {
  type: "string";
  title?: string;
  description?: string;
  oneOf: Array<{
    const: string;
    title: string;
  }>;
};
```

The titled form is also the standards-compliant replacement for the non-standard `enumNames` property, which earlier MCP schemas used for display names.